Having moved a billing specialist's work into his telecom assistant's main agent, Joaquín notices the top-level prompt has grown, and he is unsure whether to delete the old specialist's files right away.

Anthropic's single-agent-loop-kit addresses both points in the wiring part of its fold step. The subagent's route is removed from the router, and the router rules about it are deleted, so the system prompt should get shorter. If Joaquín finds himself adding to it, the kit says that content probably belongs in the skill, the instructions loaded on demand.

The files stay for now. The subagent's code and prompt remain in the repo, unused, until the person says keep. Because the route is already gone from the router, the variant scored on the eval is the system that would be kept. Joaquín shifts his additions into the skill and leaves the old code untouched.